**Placement rules for effort-only system messages in the Claude Messages API**

*I know system messages with text have strict position rules. Does that also cover one that has no content and only adjusts effort?*

It gets a looser rule. A `role: "system"` message with empty `content` that only sets `output_config.effort` (per-message effort, in beta) may come after any turn, though it belongs after everything you have already sent.

Watch for adjacency. The API evaluates back-to-back `system` messages together, so an effort-only message beside one carrying `text`, `tool_addition` or `tool_removal` blocks inherits the content rule. That rule requires following a `user` turn, or an `assistant` turn ending in a server tool result, and then ending `messages` or preceding an `assistant` turn.